Read-only mode, in Claude Tag, is an organization setting that cuts down what people can change by hand in claude.ai and Slack. Most manual changes are stopped, though a few remain allowed. The aim is to leave the pipeline as the main source of settings, where "pipeline" means the scripts or Terraform configuration calling the Claude Tag API (in beta, Claude Enterprise organizations only).